**Q: I've integrated plenty of APIs and assumed zero retention is an option on every Claude model. Correct?**

Not on every one. Claude API customers can use Anthropic's standard 30-day data retention, or Zero Data Retention (ZDR), but ZDR is limited to eligible endpoints and models.

Anthropic's most capable models are handled differently where safety monitoring requires it. For those, prompts and outputs are kept for 30 days in a governed store, and deletion happens automatically. The serving path, meaning the part that handles your request, is itself stateless. Before designing around ZDR, confirm that the specific model and endpoint you intend to call are eligible.